After a long call with a client, an account executive wants to record what was discussed and set himself a reminder for the next step, without leaving his conversation with Claude. Later he may need to find that record or cancel the reminder.

The item listing in the Claude marketplace, which connects Claude to CRM (customer relationship management) data, provides two groups of tools that fit. Notes have three: `create_note`, `edit_note`, and `search_notes`. Tasks have four: `search_tasks`, `create_task`, `update_task`, and `delete_task`. By name, `create_note` matches writing up the call and `create_task` matches the reminder, while `search_notes` and `delete_task` match his later needs. The task group includes a delete tool; the note group lists create, edit, and search only.